**Q: It would be so convenient if MCP defined a standard license or sales terms for vendors. Could I propose that?**

The project can't promote that. The Model Context Protocol (MCP) Antitrust Policy states that the project shall not promote standardization of commercial terms, and it gives terms for license and terms for sale as examples. A common vendor license or a shared set of sales terms is exactly what that rule describes. What the MCP project may establish is standards, technical requirements and specifications. Be careful about how you raise the subject, too: an individual company's terms and conditions of sale are among the things participants must not discuss in project-related or sponsored meetings, conference calls or other forums.